**Q: My todo tracker for a Claude agent (Python SDK) handles every tool result that comes through. Which ones should it ignore so it doesn't record junk or crash?**

Skip three cases: the result has no pending `TaskCreate` call, `block.is_error` is true, or the output holds no task ID. Anything that passes gets added with status `"pending"`:

```python
def handle_tool_result(self, block: ToolResultBlock, tool_use_result):
    create = self.pending_creates.pop(block.tool_use_id, None)
    if create is None or block.is_error:
        return
    task = (tool_use_result or {}).get("task") or {}
    if not task.get("id"):
        return
    self.tasks[task["id"]] = {**create, "status": "pending"}
    self.display_progress()
```

In this Agent SDK tracker, `pending_creates` holds earlier `TaskCreate` inputs keyed by tool call ID, `tool_use_result` comes from the `UserMessage`, and `display_progress` is your own redraw method. The two `or {}` fallbacks guard against missing output.